**Coordinating several Claude Code instances on one task list**

A developer running two or more Claude Code instances may want them to work from a common task list. Claude Code supports this in sessions that have the Task tools: every instance that carries an identical ID shares the list and can coordinate through it. The ID is supplied through the environment variable `CLAUDE_CODE_TASK_LIST_ID`, and it has to match in each participating instance. In Windows PowerShell, each terminal would run the following, where `api-migration` is an example ID:

```powershell
$env:CLAUDE_CODE_TASK_LIST_ID = "api-migration"
claude
```